Jonas runs an online shop and has Claude turn order emails into JSON that matches his `Order` class. His code sent the JSON schema with each beta call. After upgrading the Anthropic Python SDK from 0.x to v1, the argument that carried the schema is rejected with a `TypeError`.

This is structured outputs, and v1 removed the `output_format` parameter from `beta.messages.create()`, `beta.messages.count_tokens()` and batch request params. The schema now goes under `output_config`:

```python
client.beta.messages.create(
    ...,
    output_config={"format": {"type": "json_schema", "schema": Order.model_json_schema()}},
)
```

Jonas can also let the `parse()` helper build the schema and parse the result. The helper's own `output_format=` argument still exists and takes a type:

```python
client.beta.messages.parse(..., output_format=Order)
```

In batch request params, a type checker flags the old key but the SDK still forwards it at runtime.